**One ID field will not match every Managed Agents tool result**

Code that reads the same attribute on every result event of a Claude Managed Agents (beta) session will miss calls, because the link back to the call is named per tool kind. An MCP call (`agent.mcp_tool_use`) finishes with `agent.mcp_tool_result`, whose field is `mcp_tool_use_id`. A built-in call (`agent.tool_use`) finishes with `agent.tool_result` and `tool_use_id`. A custom call (`agent.custom_tool_use`) finishes with `user.custom_tool_result` and `custom_tool_use_id`. Anthropic's Python reference tool loop (`anthropic` 2.19.0+, Python 3.11+) files the matched ID as `"closed"`, which rules out any further prompt or run.

```python
case "agent.mcp_tool_result":
    states[event.mcp_tool_use_id] = "closed"
```